**Does Claude Code's "You should know" mod dig through my repo or step in on Claude's work?**

*I picture a second agent running commands behind my back. How much can it really do?*

It can do neither. "You should know" is a built-in Claude Code plugin (v2.1.287 or later, off by default) that posts short notes about things you might have missed. While it's enabled, a side agent rereads the conversation every so often as Claude works through a longer task. That side agent is a separate request to the same model your session uses, and it has no tools at all. Reading files, running commands, and changing what Claude does are all beyond it. Tool results that already appear in the conversation are part of what it rereads.